**Which plans and systems have Claude's built-in browser?**

*My task runs in the cloud, so I assume I can quit the desktop app while Claude browses. Also, is this Mac only?*

No on both counts. The built-in browser, which Claude uses to visit sites beside your conversation, comes with Claude Desktop for macOS, Windows, and Linux, with Linux in beta. You can use it on Pro, Max, Ultra, Team, and Enterprise plans, unless the owner of your organization has turned it off.

Leave Claude Desktop open and online the whole time Claude is browsing. That requirement holds even when the task itself runs in the cloud.